GA4 Skills by Automations.app, a Claude marketplace plugin for Google Analytics 4 (GA4), provides 12 advanced workflows according to its listing. The listing names six areas that these workflows cover: reporting, metrics, acquisition, key events, attribution and data quality. The skills are read-only and come from Automations.app.